**Category placeholders in the Bio-Research plugin**

The Bio-Research plugin lives in the `bio-research` folder of Anthropic's anthropics/knowledge-work-plugins repository on GitHub. It connects to preclinical research tools and databases through MCP servers, which are its integrations with data sources and tools, and it can be used with Cowork or installed directly in Claude Code.

Its files refer to tools by category. A placeholder of the form `~~category` stands for whatever tool the user connects in that category. When a plugin file says `~~literature`, the tool behind it might be PubMed, bioRxiv, or any other literature source that has an MCP server.

The plugin's CONNECTORS.md calls this design **tool-agnostic**: plugins describe workflows in terms of categories such as literature, clinical trials and chemical database rather than specific products. The `.mcp.json` file pre-configures specific MCP servers, but any MCP server in the same category works.

Nine categories are defined, each with its own placeholder:

1. Literature, `~~literature`
2. Scientific illustration, `~~scientific illustration`
3. Clinical trials, `~~clinical trials`
4. Chemical database, `~~chemical database`
5. Drug targets, `~~drug targets`
6. Data repository, `~~data repository`
7. Journal access, `~~journal access`
8. AI research, `~~AI research`
9. Lab platform, `~~lab platform`

The last category carries a caveat. Benchling is the server named for `~~lab platform`, but it is marked with an asterisk and the note "Placeholder — MCP URL not yet configured". No other options are listed for the lab platform category.